**Decision guide: which TextToQuant capability fits the question?**

TextToQuant is a Claude marketplace plugin that backtests plain-English trading strategies, testing their rules on real market data. It is meant for research and education only, with nothing traded inside Claude. Each question below points to one of its capabilities.

**How did this idea perform?** Run a backtest, and rerun it when needed, on crypto, forex or equities. The full report shows trade markers on a price chart, equity and drawdown, a ledger of trades, Monte Carlo and a metrics board.

**Does the result hold up under pressure?** Stress test it. TextToQuant offers walk-forward tests, parameter sweeps and multi-asset checks, along with an overfitting verdict based on Deflated Sharpe and PBO.

**Under what conditions does the strategy work?** Look at the performance breakdowns, one by market regime and one by indicator context, which show where the strategy's edge lives.

**Which version is better, and how do several assets work together?** Compare strategy variants side by side, or build a shared-capital multi-asset portfolio.

**Does the strategy need its own indicator?** Author a custom one in Python, JavaScript or Pine Script and use it in the strategy.

**What is happening in crypto?** Scan the crypto market and set alerts from Claude.

**How can the work leave the conversation?** Export the strategy to Pine Script, or share a run as a public interactive report.